# How to Write Triggers for a Test Generation Agent

These steps follow the agent triggering guide, `triggering-examples.md`, in the agent-development skill of the plugin-dev plugin (anthropics/claude-plugins-official). Its template library covers test generation alongside documentation and validation agents, and each template pairs a frontmatter `description:` with a body section headed "When to invoke".

**1. Write the description as flat prose.** Begin with "Use this agent when you need to...", give a short summary under "Typical triggers", and finish by pointing to the body:

```yaml
description: Use this agent when you need to generate tests for code that lacks them. Typical triggers include the user explicitly asking for tests for a function or module, and the assistant proactively generating tests after writing new code that has no test coverage. See "When to invoke" in the agent body.
```

**2. Put the detailed scenarios in the body as prose bullets.** Each bullet describes a situation the agent should respond to:

```markdown
## When to invoke

- **Explicit test request.** The user asks for tests covering a specific function, module, or feature. Generate a comprehensive test suite.
- **Proactive coverage after new code.** The assistant has just written new code with no accompanying tests. Generate tests before declaring the task done.
```

**3. Cover both explicit and proactive triggering.** Explicit triggering means the user asks directly, as in the first bullet. Proactive triggering means the assistant invokes the agent unasked after relevant work, as in the second.

**4. Handle different wordings inside one scenario.** If users ask for tests in several ways, say so in prose instead of adding near-duplicate bullets. The guide's own illustration of the style is "any phrasing — 'ready to ship', 'looks done'".

**5. Leave output format out of the scenarios.** The guide's best-practices summary says to keep trigger scenarios separate from output format.